With a session ID stored in `SESSION_ID` and an API key stored in `ANTHROPIC_API_KEY`, one shell command permanently removes a Managed Agents session on the Claude API:

```bash
curl https://api.anthropic.com/v1/sessions/$SESSION_ID \
    -X DELETE \
    -H 'anthropic-version: 2026-10-21' \
    -H 'anthropic-beta: managed-agents-2026-04-01' \
    -H "Authorization: Bearer $ANTHROPIC_API_KEY"
```

The key is sent in the `Authorization` header after the word `Bearer`. On success, a 200 response arrives with `type` set to `"session_deleted"`. The beta endpoint that this curl command reaches is Delete Session.